Port 8400 listens only on `127.0.0.1` in Docker Compose deployments of self-hosted Claude Managed Agents after release 0.14.0. The change applies when you upgrade from 0.14.0 or earlier, and it matters if clients connect from other machines. To serve those remote clients, put a TLS proxy on the Docker host.